**Where do I paste Okta's `jwks_uri` when registering the federation issuer for the Claude API? The sample JSON has no field for it.**

With discovery mode you don't supply it. A federation issuer in Workload Identity Federation tells Anthropic which identity provider issues your workload's tokens. For Okta, give it the URL of your custom authorization server and set the `jwks` type to `discovery`:

```json
{
  "name": "okta-prod",
  "issuer_url": "https://acme.okta.com/oauth2/aus1a2b3c4d5e6f7g8h9",
  "jwks": { "type": "discovery" }
}
```

Anthropic then reads Okta's `.well-known/openid-configuration` discovery document, finds the `jwks_uri` advertised there, and fetches the JWKS (the published signing keys) from that address. The same values apply whether you enter them in the Claude Console wizard or send them to the Admin API.